**Questions a team asks before adopting fallback credit on the Claude API**

*What problem does it solve?*
When a Claude model refuses a request and your code resends it to a different model, the cached conversation would normally be charged as a cache write a second time. Fallback credit, a beta feature of Claude Platform, avoids that double payment. The refusal carries a token, and a retry that presents the token is billed as though the conversation had been running on the second model all along.

*Who benefits?*
Three situations point to it: your application contains its own retry code for refusals, you cache long conversations or long system prompts, or you want the second model to pick up a half-finished answer instead of writing a new one from the beginning.

*We have no special retry rules. Should we still handle the token?*
No. Server-side fallback and client-side fallback both apply the credit on your behalf, so either one is the better choice when custom logic isn't needed.

*Does it work with Managed Agents?*
It does not. Fallback credit exists only on the Messages API. A refused turn in Managed Agents needs its own handling, without the credit.

*Which models are supported?*
Ten model IDs are listed for the feature:

- Fable: `claude-fable-5-2`, `claude-fable-5-1`, `claude-fable-5`
- Mythos: `claude-mythos-5-2`, `claude-mythos-5-1`
- Opus: `claude-opus-5-6`, `claude-opus-5-5`, `claude-opus-5`
- Sonnet: `claude-sonnet-5-6`, `claude-sonnet-5-5`

*Is anything needed to turn it on?*
Send the `fallback-credit-2026-07-01` beta with the original request and again with the retry.